**Moving a hardened agent to another platform**

A configuration secured on the Claude API may not carry over unchanged. Heading to Amazon Bedrock, check what differs first, because certain security settings are unavailable there or default to something else. Heading to Claude Models on Google Cloud (Anthropic managed), understand access through Google Cloud IAM before you count on workspaces as a limit. Those three platforms, plus Claude Platform on AWS, all offer Claude Managed Agents as a beta under the header `managed-agents-2026-04-01`.